An audit view at a freight forwarder shows each action Claude took next to what came back. For slow customs lookups it displays only one answer, because a later one overwrites the first in a dictionary.

The data comes from Inference hooks (Claude Enterprise only), where Anthropic posts transcripts to the company's AI security server. A `tool_result` block's `tool_use_id` equals the `id` of its matching `tool_use` block. With async tools, an application can answer a call right away and send the tool's output after the conversation has moved on. Each arrives as its own `tool_result` block, so several can share one `tool_use_id`. Collecting a list in Python keeps them all:

```python
results = {}
for message in frame["messages"]:
    for block in message["content"]:
        if block["type"] == "tool_result":
            results.setdefault(block["tool_use_id"], []).append(block["content"])
```